**Porting a machine-account script out of Python**

An online furniture retailer inherited a Python script that calls `client.organization.service_accounts` to manage the identities its backend jobs use with Claude. The web team wants it rewritten in TypeScript, and a developer who pasted the same name across can't find the property.

In Workload Identity Federation (WIF), a service account is the non-human identity a federated token acts as, and every Claude SDK spells its Admin API accessor in that language's style:

- TypeScript: `client.organization.serviceAccounts`
- C# and Go: `client.Organization.ServiceAccounts`
- Java: `client.organization().serviceAccounts()`
- PHP: `$client->organization->serviceAccounts`
- Rust: `client.organization().service_accounts()`

The retailer's TypeScript version therefore switches to camelCase. Java and Rust reach the resource through method calls, and Rust retains the underscore. In all languages the request must carry an OAuth access token with the `org:admin` scope, because these endpoints take no Admin API keys.